**`All()` iterators in the Anthropic Go SDK**

`All()` iterators were added to the Anthropic Go SDK client in version 1.79.0, released on 2026-10-07. They were added in two places: SSE (server-sent events) streams and auto-pagers. A later change also affected streaming. Version 1.83.0, released on 2026-10-20, made the client yield server-sent events whose event names it does not recognize.